`DELETE /v1/organizations/plugins/{plugin_id}/installation_settings/{target}` removes an installation setting, which is the Plugins API rule for who can use an organization-owned plugin in Claude Enterprise. This endpoint keeps working normally while the organization's customer-managed encryption key is unavailable. So do the `POST` to the same path, which sets the value for the whole organization or one group, and `GET /v1/organizations/plugins/{plugin_id}/installation_settings`, which reads the settings.